**Q: It only reads public pages, so I was going to switch web fetch on for every Claude request by default. Any downside?**

There is one to think through first: data exfiltration, meaning data leaving your environment through the fetch requests. The risk arises when Claude processes untrusted input alongside sensitive data with the web fetch tool enabled. For that reason, use the tool only in trusted environments or when the data being handled is non-sensitive.

The Claude API restricts which URLs can be fetched, but residual risk remains. Where exfiltration is a concern, disabling web fetch entirely is one option. On the Messages API the tool is enabled by adding it to the request's `tools`, so leave it out of those requests. In Managed Agents it is on by default in the agent toolset.